**Questions developers ask about streamed thinking summaries**

A thinking summary is a summary of Claude's reasoning that a Claude API request streams ahead of the answer when `display` in the `thinking` field is `"summarized"`.

*Will every response contain a summary?*
No. Claude can skip thinking, and in that case the first thing in the stream is text. A client should handle both openings.

*Does the summary flow at a steady pace?*
It may not. Thinking can come through in large chunks, separated by pauses, so uneven output is expected.

*Can I keep only the printed summary and continue the conversation from it?*
The thinking block also has a signature, which is the last part of the block to stream. For a follow-up turn, let the SDK's helper build the final message, because that preserves the signature.

*Is this a beta feature, and where does it run?*
Its status is stable on all of these platforms: the Claude API, Amazon Bedrock, Amazon Bedrock (bedrock-runtime), Claude Platform on AWS, Microsoft Foundry, and Claude Models on Google Cloud in both the Anthropic managed and Google managed offerings.

*What is its zero data retention status?*
It is eligible for zero data retention (ZDR). That eligibility has an exception attached: restrictions apply to Covered Models.